# Troubleshooting: users can't import claude.ai history into Claude Desktop on 3P

This entry is for organizations moving from Claude Enterprise to Claude Desktop on 3P, the desktop app running on a third-party inference provider. Work through the causes in order.

**Only one switch is on.** Import depends on two settings, each off by default. In claude.ai, an Owner or Primary Owner must turn on "Allow members to export their own data" under Organization settings > Data and privacy. Separately, an admin must turn on the import wizard in Claude Desktop.

**The export setting can't be enabled.** Member data export is unavailable in a HIPAA-ready organization, so claude.ai chats and projects can't be imported there. Cowork and Claude Code sessions already on the computer can still be imported, provided import isn't limited to specific organizations.

**Sign-in or the export fetch is blocked by the network.** During those two actions, the wizard has to reach these hosts:

```
claude.ai
hcaptcha.com
*.hcaptcha.com
api.anthropic.com
storage.googleapis.com
```

Leave them open until your cutoff date, the last day users can access work in claude.ai. Importing an export file that was already downloaded uses none of them.

**An account is refused, or file import is unavailable.** Check whether `allowedOrganizationUuids` is set under `claudeAiImport`. This organization allowlist, which requires version 2.26454.0 or later, accepts only the claude.ai organizations it lists, and only by sign-in. It refuses personal accounts and turns off import from a file or from earlier local sessions. The downloaded-file route is therefore no workaround for blocked hosts while the allowlist is set. The allowlist leaves the automatic import of earlier third-party sessions unaffected.